Adaptive thinking, Claude's per-request determination of whether and how long to reason on Claude Platform, runs on these models, grouped by family:

- Opus: `claude-opus-4-6`, `claude-opus-4-7`, `claude-opus-4-8`, `claude-opus-5`, `claude-opus-5-5`, `claude-opus-5-6`
- Sonnet: `claude-sonnet-4-6`, `claude-sonnet-5`, `claude-sonnet-5-5`, `claude-sonnet-5-6`
- Haiku: `claude-haiku-5-5` only
- Fable: `claude-fable-5`, `claude-fable-5-1`, `claude-fable-5-2`
- Mythos: `claude-mythos-preview`, `claude-mythos-5`, `claude-mythos-5-1`, `claude-mythos-5-2`